**Missing execute permission on the way to a plugin manifest**

Claude Code needs to traverse each directory between it and a marketplace plugin's manifest at `.claude-plugin/plugin.json`, so you need execute permission on all of them. The folders above the manifest are only part of the check: wherever a symlink appears along the way, the directories leading to the link's destination need checking too. Restoring that permission is the remedy when `Plugin not loaded: its manifest ... was not read` gives a reason ending in the code `EACCES`.